Product Tracking Skills, according to its listing in the Claude plugin marketplace, generates production-ready SDK wrapper code for 25+ analytics platforms. An SDK wrapper is code that sits around a platform's software development kit so the application can send tracking calls through it. The listing names Segment, Amplitude, Mixpanel and PostHog as examples and says there are more.